Set Up Slack Channel, `POST /v1/organizations/claude_tag/slack_channels`, is the beta Claude Tag API endpoint that sets a Slack channel up and returns it with its identifier. This curl call identifies the channel in `slack`, turns Claude on and stores instructions through the optional `settings`, and passes the beta header `experimental-claude-tag-2026-10-21`. The organization must own the workspace.

```bash
curl https://api.anthropic.com/v1/organizations/claude_tag/slack_channels \
    -H 'Content-Type: application/json' \
    -H 'anthropic-version: 2026-10-21' \
    -H 'anthropic-beta: experimental-claude-tag-2026-10-21' \
    -H "Authorization: Bearer $ANTHROPIC_API_KEY" \
    -d '{
          "slack": {
            "channel_id": "C0456EFGH",
            "workspace_id": "T0123ABCD"
          },
          "settings": {
            "enabled": true,
            "instructions": "Keep replies short."
          }
        }'
```